**Claude behaves differently in two of our Slack channels and nobody remembers configuring it that way. How do I trace why?**

Audit the settings with the Claude Tag API (beta, Claude Enterprise only). An audit shows which Claude Tag settings apply and where each comes from. Claude Tag, meaning Claude in Slack, keeps settings at three levels: your Slack defaults in claude.ai, each workspace, and each channel.

In a channel's JSON, `settings` holds only what the channel stores, and `sources` names the level behind each stored value. A `null` for `enabled` means the channel inherits whether Claude is on, so read what applies in the channel to find out. Go setting by setting, because each one has its own values, limits and inheritance rule. A channel's instructions, for example, add to its workspace's.